Working with projects, timelines and jobs while editing video in a Claude chat involves eleven tools from one marketplace plugin:

```
account_usage
apply_timeline
cancel_job
check_timeline
create_project
docs
export_video
job_status
list_projects
print_timeline
project_status
```

Three of the names refer to a timeline, three to projects and two to jobs. All of them appear in the tool list of Cardboard, the AI video editor listed in the Claude marketplace.